Two different availability entries exist under the Amazon Bedrock name, and the endpoint decides which applies. Amazon Bedrock shares an "All models" entry with the Claude API and Claude Platform on AWS, while `bedrock-runtime` names its supported models one by one. Both entries concern streaming a brief line about Claude's current task during reasoning, in beta, through the Messages API. That capability is thinking titles, requested with the `thinking-display-titles-2026-12-01` header.